After six hours of leading the response to a warehouse system outage, an infrastructure engineer at a furniture retailer is about to hand control to a colleague in another time zone. She is tired and worried about leaving the next person without the picture they need.

The Rootly plugin for Claude includes a slash command for this transition:

```
/handoff
```

Its description reads "Prepare a Rootly shift or incident commander handoff." The command therefore covers two cases. One is the incident commander handoff, where the person leading an incident passes that role to someone else, as she is doing now. The other is the shift handoff, which she would use on an ordinary day when her on-call shift ends and a teammate's begins.